**Q: Zero Data Retention on Claude Platform on AWS: available? How do I get it?**

Yes, on request. Zero Data Retention (ZDR) is enabled for your organization through your Anthropic account representative, so that is the person to contact. The data retention policy for Claude Platform on AWS is the one that governs the first-party Claude API; going through AWS doesn't give you a different policy.

Check your model list during that conversation, because a ZDR arrangement might not extend to every model. Covered Models, a group that includes Claude Opus 5.6, require 30-day data retention unless your organization qualifies to use them under ZDR.